After reorganizing her team's helper definitions, a DevOps lead finds that two have disappeared from Claude Code. The helpers are custom subagents, and Claude Code skips files with certain frontmatter problems in a project, user, managed, or `--add-dir` `agents` directory. It records why in the debug log, which she sees by running Claude Code with `--debug`:

```bash
claude --debug
```

These problems cause a skip and a log entry:

- The `name` starts with `-`, contains `:`, or is longer than 256 characters.
- The file has a `name` but no `description`.
- The YAML doesn't parse, in which case no fields are read and the parse error is logged.

One of her files was named `ops:deployer`, and the other had lost its `description`. Plugin subagents differ: one whose frontmatter has no `name` or doesn't parse can still load, under its filename.